**Why anyone can submit tokens to your pools once Claude Tag's exchange is allowed**

Opening a VPC Service Controls perimeter so that Claude can exchange its token has a side effect: every workload identity pool in that project can then receive tokens from any sender. Google insists that this particular rule admit any identity, so it can't be narrowed to Claude alone. Sending a token is not the same as having it accepted, since the provider in each pool still makes that decision. The rule in question is the ingress rule for `sts.googleapis.com`, set to `ANY_IDENTITY`, used by a Claude Tag Google Cloud identity connection.